Session by session is how Claude Managed Agents organizes the findings for an agent that risk detection has flagged. Reaching that grouped view is the first step of an investigation, and an administrator has two ways to do it. From the inbox, the email offers **Review flagged agent**. Without the email, the administrator goes to the **Risk detection** page and selects the risk there.